A game design student has installed a Claude Code plugin for controlling his editor, has his class project open, and finds that Claude isn't connected to it. He needs to know what has to happen on the editor's side.

The Unreal Engine Skills plugin talks to Unreal Editor through the Model Context Protocol (MCP), so an MCP server has to be running. Setup has two parts, in this order. First, two plugins must be enabled in Unreal Editor: ModelContextProtocol and AllToolsets. Both are needed. Second, the MCP server is started by entering this command in the console:

```
ModelContextProtocol.StartServer
```

Once Claude Code is connected, the student can ask Claude to work on the project in natural language, with a request such as "Add a Niagara emitter to the campfire actor."